**Before and after: tightening a CSV export upload in the Anthropic Python SDK**

The first version of this script wrote its CSV bytes to disk only to upload them, and it reported every failure the same way:

```python
Path("/tmp/sales.csv").write_bytes(csv_bytes)
try:
    client.files.upload(file=Path("/tmp/sales.csv"))
except Exception:
    print("upload failed")
```

The call is valid, since `client.files.upload()` accepts a `PathLike` object for `file`. The detour through disk is unnecessary, though. Bytes already in memory can travel in a `(filename, content, content_type)` tuple, and a `BinaryIO` file-like object is the third accepted form.

The handler discards useful information. The SDK raises a subclass of `anthropic.APIError` both when it can't connect and when the API returns a 4xx or 5xx response, and the class says which happened. `APIConnectionError` means that the API was unreachable or that the request timed out. `APIStatusError` means that an error response arrived, and it exposes the HTTP status as `status_code` and the raw `httpx2.Response`, with its headers, as `response`.

```python
import anthropic

client = anthropic.Anthropic()
csv_bytes = b"region,total\nnorth,120\n"

try:
    client.files.upload(file=("sales.csv", csv_bytes, "text/csv"))
except anthropic.APIStatusError as err:
    print("API error", err.status_code, err.response.headers)
except anthropic.APIConnectionError:
    print("no connection, or timed out")
```

Moving the script to `AsyncAnthropic` later would leave the `file` argument unchanged, because the async client has the exact same interface. If the export does end up on disk again, passing a `Path` to the async client gets its contents read asynchronously and automatically.